Removing a Claude Managed Agents agent and environment created with the beta Anthropic Terraform provider takes an apply before the destroy. Running `terraform destroy` straight away ends in an error, since deletion protection is enabled by default. Once protection is off, destroy archives the agent and deletes the environment. Turning it off means adding one argument to each of the two resource blocks and running `terraform apply`:

```hcl
deletion_protection = false
```